A draft firewall ticket for an antiques auction house's lot-description agent has one entry for "the model" and a broad entry for "search engines and any page the agent reads." The developer wants to check both before submitting.

On a self-hosted Claude Managed Agents server, the first entry may be too narrow. Model access involves up to three destinations:

- the inference provider, which answers model calls
- the services that issue the server's credential for model calls, if the credential comes from a service
- a cloud provider's model-listing service, if the provider lists its models separately

The second entry isn't needed for the server. Where the inference provider offers the web search and web fetch tools, the provider runs them, and the server opens no connection for them. Both tools are off until they are turned on in the server's settings.